**Worked example: locating policy for a service in Wyoming and Alabama**

Suppose a reader wants the Medicaid policy for a given service and starts from the notes in `STATES.md`, the scrape checklist of the fraud-detection skill in anthropics/healthcare.

**Wyoming.** The Acentra fiscal-agent portal publishes three monolithic PDFs, one per claim type: CMS-1500, Institutional and Dental. Their filenames are versioned quarterly. With no separate file per service, a service's policy is addressed by a `#page=` chapter anchor within the relevant PDF. Two topics lead elsewhere. Pharmacy is carved to a pharmacy benefit manager (PBM), and the home- and community-based services (HCBS) waivers are on health.wyo.gov. The checklist records similar carve-outs in Idaho, where pharmacy goes to a PBM at idaho.fhsc.com, and in Alaska, where HCBS/PCS is under DSDS.

**Alabama.** The provider manual is also quarterly, with April 2026 as the edition recorded, but it is split into per-chapter PDFs. A CPT/CDT click-through guards the `.aspx` index page, while curl fetches the chapter PDFs directly. A search for an ambulance or non-emergency transportation (NET) billing chapter finds nothing, so the scrape used Alabama Admin Code 560-X-18 in its place.

**The same transportation question in other states.** The checklist lists non-emergency medical transportation (NEMT) as brokered in South Carolina, Iowa, Arkansas, Rhode Island, Delaware and DC. Three of these, South Carolina, Iowa and Delaware, are noted as having no NEMT manual to retrieve.